**Spending less on the experiment without weakening it**

An eval hill-climb improves a Claude-powered app by repeated rounds of change and measurement on a fixed set of cases. Its price is the baseline plus all planned rounds, `(N + 1) × R × $X`, where N counts rounds, R counts repetitions and $X is the cost of one pass at one repetition. The estimate is built from real numbers and serves to agree on a ceiling.

Four levers reduce the total. Rounds can be cut, repetitions can be cut, and the judge can be swapped for a cheaper model. The fourth lever trims the eval to its discriminating cases: rank cases by how much their results varied across repetitions in the baseline run, keep the top K, and at the end run the full set on both the baseline and the winner to confirm the result.

Trimming is a choice made openly with the person who approves the budget. Inside the loop, the default is the same set of cases in every round, never shrunk silently to fit a budget. The N, R and case count behind the estimate have to be the ones that run, and an overrun caused by repetitions or by the data split is raised before work proceeds.

A further saving is available when cost reduction is the goal and the candidate is prompt text. An instruction consumes input tokens on each request, so multiply its per-request tokens by the requests per case and set that against the predicted saving. Some candidates fail this arithmetic before any round is spent on them.